**Is the security-guidance plugin Enterprise-only? And does it cost extra?**

It's available on all plans. What it costs depends on the layer, because this Claude Code plugin, which has Claude review its own code changes for vulnerabilities, runs three kinds of checks.

The per-edit pattern check is a deterministic string match. No model is called, so it adds nothing.

The other two layers do call a model: the end-of-turn review of the diff after each of Claude's responses, and the commit review when Claude runs `git commit` or `git push` through its Bash tool. Each spends additional model usage, and that counts toward your usage the same way any other Claude request does.